New Code sessions in Claude Desktop on 3P normally open in Auto mode, where Claude judges which actions need approval, unless an administrator sets one boolean to `false`. Leaving that boolean unset keeps Auto mode to Code, and setting it to `true` extends it to the Claude tab. Checking a risky action means passing session details, including folder paths and a user name, to the organization's provider, so any gateway in between has to forward the check and return its result. The key, labeled "Allow Auto mode" and present since version 1.10628.0, is `autoModeEnabled`.